**Where to look for docs, API details and sample code on the Zoom Video SDK for Linux**

Developers working with the Zoom Video SDK for Linux get three main pointers from the Zoom plugin in Anthropic's knowledge-work-plugins repository. For the official docs, its Linux reference gives developers.zoom.us/docs/video-sdk/linux/. For the API reference, the address is marketplacefront.zoom.us/sdk/custom/linux/. Anyone who wants sample code to read is sent to GitHub, where the repository is called `zoom/videosdk-linux-raw-recording-sample`.